**Q: We run an existing service and want AI models to be able to use what it does. Which side of MCP should we write?**

An MCP server is the side that fits. With the Model Context Protocol (MCP), a developer who wants to expose a service's capabilities to AI models might build just an MCP server and skip the MCP client. That matches common practice, since real-world projects typically implement one side or the other rather than both. For a small example of a server, the chatbot project in the Claude Academy course "Claude with Google Cloud's Vertex AI" has one that exposes two tools to Claude, for reading and for updating a document's contents. That course project also builds a client, but only for teaching purposes.